# Worked example: from a password-protected PDF to a spreadsheet

Suppose you hold `encrypted.pdf`, you know that its password is `mypassword`, and you want the tables from its first five pages. The techniques below come from the `pdf` skill in the research-agent demo of Anthropic's claude-agent-sdk-demos repository.

First, remove the password with the command-line tool qpdf. The command works by supplying the password, and it writes an unlocked copy.

```bash
qpdf --password=mypassword --decrypt encrypted.pdf decrypted.pdf
```

Next, confirm which document this is. In the Python library pypdf, `reader.metadata` carries `title`, `author`, `subject` and `creator`.

```python
from pypdf import PdfReader

reader = PdfReader("decrypted.pdf")
meta = reader.metadata
print(f"Title: {meta.title}")
print(f"Author: {meta.author}")
```

Now cut out pages 1-5. If the first page needs turning, `--rotate=+90:1` rotates page 1 by 90 degrees; pypdf's `page.rotate(90)` is the Python route and turns a page clockwise.

```bash
qpdf decrypted.pdf --pages . 1-5 -- pages1-5.pdf
qpdf pages1-5.pdf output.pdf --rotate=+90:1
```

Had the tables been spread over two files, `qpdf --empty --pages file1.pdf file2.pdf -- merged.pdf` would join them.

Finally, extract the tables with pdfplumber and load them into pandas. Empty tables are skipped, the first row of each table becomes the header, and the combined frame is exported without an index column.

```python
import pdfplumber
import pandas as pd

with pdfplumber.open("output.pdf") as pdf:
    all_tables = []
    for page in pdf.pages:
        for table in page.extract_tables():
            if table:
                all_tables.append(pd.DataFrame(table[1:], columns=table[0]))

if all_tables:
    combined_df = pd.concat(all_tables, ignore_index=True)
    combined_df.to_excel("extracted_tables.xlsx", index=False)
```